Say a product shows only Claude's final answer and wants that answer on screen as early as possible, while the model thinks before replying. The text after the thinking can start sooner if the Claude API streams nothing readable during the thinking phase, which is arranged through the `display` field of the thinking configuration. A developer should not read this as a cut in reasoning: the model performs all of its thinking regardless, and only the start of the final text can move.